Which credential goes in the client? A build engineer at a game studio asks this while adapting a dialogue-drafting script, written with an official OpenAI SDK, to try Claude. An administrator has handed him a service account key that covers the whole organization.

Requests through Claude's OpenAI SDK compatibility layer, which lets OpenAI SDK code call the Claude API, authenticate with a Developer API key from the Claude Console. That key goes where the OpenAI key used to be.

His key type adds one requirement. A personal or service account key scoped to the organization must be accompanied by the `anthropic-workspace-id` header on every request. One way to cover all calls is to set the header once as a default header on the client. The Developer API keys page explains how to select a workspace.